**Q: Our older plant profile still has a downtime cost per hour in it, and we also have a rates file. Am I right that the morning-plant-pulse engine goes with the rates file?**

Yes. In `pulse_compute.py`, the engine of the morning-plant-pulse skill in Claude for Manufacturing, `--rates` points to the `## Plant rates` file at `rates_path`, and its downtime cost per hour wins over a value left in an older profile.

The profile comes in through `--profile`, which accepts any file holding the `## Plant context` block. That is `profile_path` from `plant_setup.py find`, or, for an older profile, the memory file or a `plant-context.md` in the drop. Without a profile, the engine assumes the time zone and the day start and lists them in `context.assumptions` in its `pulse_model.json` output.